Beatriz is prototyping with Managed Agents from Claude Code and wants her test sessions to remain afterward so that she can inspect them. Later that week she plans to share an add-on she wrote, stored in a folder outside her project.

Claude Code 2.1.300 updated a skill (packaged guidance that Claude follows for a kind of task) for each job. The `claude-api` skill now leaves Managed Agents sessions in place unless the user asks to archive or delete them, so Beatriz's sessions stay until she requests cleanup.

The built-in `plugin-authoring` skill improved its sharing of mods, Claude Code's add-ons. Claude scans a mod's files for keys before opening them, and it asks before scanning a folder outside the project. Beatriz should expect that question, given where her mod lives.